A collector that can't read gzip still has a path to receiving Claude API spans. Responding to a compressed delivery with status `400`, `406`, `415` or `422` prompts an immediate second send of those spans with no compression, and later requests to that destination usually stay uncompressed for roughly a day. This is the fallback for the API's normal OpenTelemetry delivery format, which is marked `Content-Encoding: gzip`. Compressed or not, each request identifies itself with `User-Agent: Claude-Platform`.